**Q: I've shipped a few Zoom Contact Center integrations on iOS, and I assumed rejoining a video session just meant calling `fetchUI` again. Is that how rejoin works?**

Not as the Zoom plugin's iOS lifecycle reference in Anthropic's knowledge-work-plugins repository describes it. Rejoin is a separate flow with four steps:

1. Configure the app URL scheme and the admin rejoin URL.
2. Forward the `open url` callback to a rejoin handler.
3. Call the video service's rejoin API with a prepared `ZoomCCItem`.
4. Push the returned view controller in the completion block.

In that reference, `fetchUI` appears as the last step of service initialization. For a rejoin, the view controller comes back from the video service rejoin call, and the app pushes it inside the completion block.